**Q: I've always figured each Office add-in starts from zero. After editing my model in Claude for Excel, do I need to re-explain the quarter and my thesis in PowerPoint?**

No. The conversation carries from Claude for Excel into Claude for PowerPoint. When you open the deck, Claude already knows which cells you changed in Excel, so you don't have to go over the earnings print or the thesis again. A short request is enough:

```
build me the page
```

Sign off on the cells in Excel first, then open the deck. The earlier handoff in the post-earnings workflow is different: to go from Claude Cowork to Claude for Excel, you paste a one-paragraph brief with cell references into the Excel sidebar.